**The `plugin.register` event in Claude Code mods**

`plugin.register` is the event a Claude Code mod, a plugin that runs code, receives each time another mod is about to load. It carries the list that `claude plugin validate` prints for that mod. A mod named in the `prependPlugins` setting can read the list and refuse the mod that is loading. A JavaScript hook that lets every mod through looks like this:

```javascript
export function register(on) {
  on('plugin.register', async ($, e, next) => {
    return next(e)
  })
}
```